**I'm an admin of sorts but can't configure Inference hooks. Who can, and which organizations qualify?**

Configuration needs the `organization:manage` permission, and only the Owner and Primary owner roles hold it. Ask someone with one of those roles.

The organization type matters too. Inference hooks, which send governed prompts to your AI security server for an allow or deny verdict, are available to Claude Enterprise organizations only. Claude Platform organizations, meaning API access through the Platform, are out of scope. The feature also isn't available on Amazon Bedrock or Google Cloud.